**Q: A colleague told me to import my claude.ai chats from Settings, but I can't find anything like that in Claude Desktop. We run it in third-party mode. What am I missing?**

Most likely your administrator hasn't turned import on. The import wizard in Claude Desktop on third-party (3P) is off by default. While it is off, you see one of two things: Settings has no **Import & export** page at all, or the page exists but has no **Import…** button and reports that import is turned off.

Ask your administrator to set `claudeAiImport` with `enabled` set to `true` in the managed configuration. After that, **Settings > Import & export** offers the **Import…** button that opens the **Import from Claude** wizard.